The tenant-scope rules in Anthropic's Small Business plugin extend to email: for their purpose, a mailbox is a document store, and a document store is not assumed to be the owner's. A connected Gmail or Microsoft 365 account counts as the business owner's only after one of two conditions is met. Either its address matches the business context, the block recording the business name and website domain, or the owner names it.